**Q: My agent reads files one call at a time, and I'd like to nudge it at each step to batch independent reads. What's the right mechanism in the Claude Messages API?**

A turn-scoped system message fits, and a per-turn reminder in a tool loop is its main use. It is a `role: "system"` message that the model receives only until a later user message exists. Whenever the model should see the nudge, append it after the `user` message that carries the `tool_result` blocks:

```json
{
  "role": "system",
  "clear_at": "next_user_message",
  "content": "Request independent reads in one turn."
}
```

Put all of a round's tool results in one user message, with the reminder after it. The feature is in beta and requires the `mid-conversation-system-clear-at-2026-08-21` header. Claude Sonnet 5.5 might ignore a reminder that follows every tool result, so send it less often there.